A museum's finance officer prefers one payment a year for software and is considering yearly billing for the staff's Claude access. Her concern is what happens if the curators need the higher seat type several months in. She fears being billed for a full year of the upgrade.

With an annual Claude Team plan, the organization is charged for the year up front. Seat upgrades made later, such as moving a seat from Standard to Premium, are prorated for the days left in the subscription year, so the museum pays only for the remaining portion, and that prorated amount is charged immediately. This mirrors how monthly plans treat upgrades within a billing cycle. If a curator leaves during the subscription year, there is no immediate credit or refund, and the seat becomes available to assign to another team member.